**Design note: the components of a Linked billing integration**

*Scope.* Our product will let customers pay for their Claude usage through their own Claude organizations. The feature is Linked billing, part of Claude Platform OAuth.

*OAuth app.* This is how our product is registered with Anthropic. One of the Admins of our Claude organization has to create it in the Claude Console, and it supplies the client ID for our product. Customers see the app's name, its logo and what it asks for on the approval page, so we should choose a name and logo that they will recognize.

*Identity provider.* Offering Linked billing also requires an identity provider that issues tokens to our back end. The back end can use such a token to authenticate its calls to `auth.claude.com` by way of Workload Identity Federation. Any OpenID Connect issuer is accepted, so the choice among issuers of that kind is ours.

*Linking protocol.* Customers are linked through the OAuth authorization code flow with PKCE.

*Customer prerequisite.* Each customer needs a Claude organization that pays Anthropic directly. The sales team should confirm this before promising the feature.

*Risk.* Claude Platform OAuth is a Beta Service, meaning prerelease software governed by our agreement with Anthropic, such as the Commercial Terms of Service, and by the Service Specific Terms. It might not be suitable for production, and its endpoints, parameters and behavior may change while the beta lasts. We will keep the linking code in one module so that such changes are easier to absorb.